**Q: When we turn on Claude Tag in Slack, it just borrows my logins to reach our dashboards and repos, right?**

No. Claude Tag, which is @Claude in your Slack channels, starts with no access to anything. An Owner of your Claude organization provisions it an identity that has its own service-account credentials. That set of credentials is called an "access bundle", and the Owner scopes it either to your Slack workspace or to specific channels. So if you want @Claude to read your metrics or your code host from the on-call channel, the Owner has to attach those connections to the bundle and make sure the channel falls within its scope.